An API designer has a type with two dozen fields, and only a handful relate to the feature she is planning. She also wants to explain a couple of them. The html-plan plugin, whose README promises "a plan you can read in a minute and answer in place", shows data shapes in a `doc-schema` block, and its skill gives rules for this case.

The block should display only the 5 to 10 members that matter. The rest are folded into a single comment that counts them, such as `// … 14 more`, so the reader knows the shape is larger than what appears. Explanations go inside the shape as comments in the schema's own language, the one named by the block's `lang` attribute, and each note should be one clause long.